How good and how relevant an external knowledge base is, and how good and relevant the material pulled from it at query time turns out to be, shape how well a retrieval-backed language model application works. For a developer feeding retrieved documents to Claude, both the stored collection and the retrieved results matter. This dependence is a property of retrieval augmented generation (RAG).